**Q: Our MCP server has a slow tool that builds a big report and saves it. Members will call it from claude.ai over a Claude Enterprise MCP tunnel. Can I count on each call finishing?**

Don't design on that assumption. Calls that reach a Model Context Protocol (MCP) server through a Claude Enterprise MCP tunnel can be interrupted, and the recommended practice is to make long-running tools safe to repeat. For your report tool, that means that running the same request again after an interrupted call should cause no harm, such as a second saved copy that you didn't want. The tunnel's limits for MCP servers cover interrupted calls, so review them before you connect the tool.